# What Research Does in Claude

Research is a feature of the Claude apps that changes how Claude finds and analyzes information. With Research on, Claude works agentically, meaning that it directs the investigation itself. It runs multiple searches, each building on the ones before, and it determines exactly what to look into next. Claude explores different angles of the question automatically and works through the open questions systematically.

The result is a thorough answer delivered in minutes. That answer comes with citations that are easy to check, so the person reading it can verify the findings against their sources.

Research covers two kinds of material. One is the web. The other is the user's internal context, such as Gmail, Google Calendar, and Google Docs, which Claude draws on when those services are connected. Once Research is turned on, asking Claude a question starts the process across both.

Access depends on the plan and on one setting. Research is available on the paid Claude plans, which are Pro, Max, Team, and Enterprise, and it can be used in Claude on the web, Claude Desktop, or Claude Mobile. Web search, the setting that lets Claude search the web, has to be turned on, because Research does not function without it.